**Getting data into and out of a self-hosted agent session**

A developer who runs Claude Managed Agents on their own server often needs to hand an agent some input files and collect what it produces. Two routes exist for that exchange on a self-hosted server. One is the working directory of the sandbox, and the other is the Files API. Data reaches a session and leaves it through either of these.